A systems administrator keeps his home directory tidy and dislikes tools that scatter links into his configuration folders. Before setting up a pocket-computer kit, he asks how Claude will know the device's details and whether that means linking files into his skills folder.

With the cwc-makers plugin for Claude Code, no such links are needed. The plugin's skill content is vendored, meaning copied into the plugin itself, from the upstream `moremas/build-with-claude` repository. This is done so that Claude has the domain knowledge in context without symlinking anything into `~/.claude/skills/`.

The vendored skills are `skills/m5-onboard/`, the provisioning playbook for the M5Stack Cardputer-Adv, and `skills/cardputer-buddy/`, for iterating on apps afterward. Both arrive with the plugin when he runs `/plugin install cwc-makers@claude-plugins-official`.